Anthropic and Deloitte's webinar "Transform Legacy Systems into Strategic Assets: Code Modernization with AI" addresses both why to modernize and how to roll the work out. For the business case, it quantifies the cost of technical debt on developer productivity. For implementation, it gives guidance on building a phased approach that moves from a pilot to enterprise-wide transformation.